A graduate student building a Linux bot to join his lab's video seminars has an empty C++ header open and wants to know what belongs at the top before he declares any class. The "Session Join Pattern" example for the Zoom Video SDK on Linux, part of the Zoom plugin in `anthropics/knowledge-work-plugins`, opens its `BotDelegate.h` this way:

```cpp
#include "zoom_video_sdk_api.h"
#include "zoom_video_sdk_interface.h"
#include "zoom_video_sdk_delegate_interface.h"
#include <stdio.h>
#include <atomic>

USING_ZOOM_VIDEO_SDK_NAMESPACE
```

Three includes are Zoom Video SDK headers, and two are standard ones. The standard headers match what the example uses: its implementation file prints events with `printf`, and the class holds a `std::atomic<bool>` member. The macro `USING_ZOOM_VIDEO_SDK_NAMESPACE` sits after the includes and before the declaration of `BotDelegate`, the class that derives from `IZoomVideoSDKDelegate` to receive session callbacks. The student copies this order.